`.txt` and `.md` are forbidden as formats for a saved document under the shared reply rules of the Claude for Manufacturing plugin. A document here is something a person reads, signs or sends, such as a quote. The rule is worded "Never `.txt` or `.md` for a document." Its reason is that a plain-text quote reads as a draft nobody finished, and plain text is what a person gets when no format is named.